**Restarted the updated Agent Proxy on my VM. How do I know it's healthy?**

Run two checks on the self-hosted Agent Proxy's VM. The readiness request should print `200` within about 30 seconds:

```bash
curl -s -o /dev/null -w '%{http_code}\n' http://127.0.0.1:8081/readyz
```

Next, run Claude Code's `doctor` subcommand as the proxy's account, using the account and path from your systemd unit:

```bash
sudo -u agent-proxy -H /var/lib/agent-proxy/.local/bin/claude self-hosted-agent-proxy doctor --key-file /etc/agent-proxy/agent-proxy-key
```

Three lines should show a check mark: `pinned version:`, `API:`, and `proxy on this machine`. If the unit sets `XDG_DATA_HOME`, add `env XDG_DATA_HOME=<path>` after `-H`. Even when both checks pass, keep the old Claude Code and proxy version on disk until a runner's session has worked through the updated proxy.